**Q: If I install Agent Approval Check, I can turn off GitHub's own review rules on main, since it handles approvals now. Right? And how do I install it?**

Keep those rules on. Agent Approval Check, the anthropics/claude-code-action gate for agent-authored pull requests, is designed to run alongside GitHub's native branch protection and does not replace it.

Installation takes two steps. Copy `examples/agent-approval-check.yml` into `.github/workflows/` in your repository, then add `agent-approval-check` to the required status checks on your protected branch.

On that same branch you should also require at least 1 approving review from someone with write access, and enable "Dismiss stale pull request approvals when new commits are pushed".